Twelve characters is the maximum for a question header, and 1-2 sentences is the recommended length of a description, when a Claude Code slash command asks questions with the AskUserQuestion tool. The same guidance prefers "Which database?" to "Choose option?" because it is specific, asks that pros and cons appear in option descriptions, and wants question text that makes sense alone and guides the user to an informed choice. These are the "Question Writing" best practices from the command-development skill of Anthropic's plugin-dev plugin.